Priya runs the platform team at a logistics company that executes Claude Code cloud sessions on its own hosts. She wants her choice about usage reporting to Anthropic to stick, and she worries that settings pushed down from the server will quietly overwrite it.

In a Claude Code self-hosted environment, which is in public beta on Team and Enterprise plans, the runner is the process that executes those sessions. The sessions it starts are child processes, and they send operational telemetry to Anthropic unless the operator turns it off. Priya should set her telemetry variables, such as `DISABLE_TELEMETRY`, on the runner process itself. The runner applies the server-provided environment variables first and then re-asserts the operator's telemetry variables, so her setting wins over the server's.